**Guiding thinking depth from TypeScript**

How hard Claude works on a response can be tuned per `query()` call in the TypeScript Agent SDK. The levels run `'low'`, `'medium'`, `'high'`, `'xhigh'`, `'max'`, and the chosen one acts alongside adaptive thinking to steer thinking depth. No level is set unless you choose one, because the value starts as `undefined`. The field to fill in is `effort`.

```typescript
options: { effort: 'xhigh' }
```